**Organization Webhook Endpoint operations (Claude beta API)**

Organization webhook endpoints in the Claude beta API are managed under `/v1/organizations/webhooks`. The collection path handles creation and listing, while the path with a `{webhook_endpoint_id}` handles a single endpoint. Update Organization Webhook Endpoint uses `POST` and changes only the fields included in the request.

```
POST   /v1/organizations/webhooks                         create
GET    /v1/organizations/webhooks                         list
GET    /v1/organizations/webhooks/{webhook_endpoint_id}   retrieve
POST   /v1/organizations/webhooks/{webhook_endpoint_id}   update
DELETE /v1/organizations/webhooks/{webhook_endpoint_id}   delete
```